# Comparing the entry formats in the data-context-extractor domain template

Anthropic's Data Analyst plugin includes a skill called data-context-extractor, whose domain template is the pattern for reference files on one data domain. Different kinds of knowledge get different formats within it.

| Part of the template | What one entry describes | What it records |
|---|---|---|
| Entity Clarification | One meaning of an ambiguous business term | Definition, table, ID field |
| Column table (under Key Tables) | One column | Column, Type, Description, Notes |
| Key Metrics | One metric | Definition, Table, Formula, Notes |
| Sample Queries | One SQL example | A purpose label and the query |
| Related Dashboards (optional) | One dashboard | Link and what to use it for |

Two of these formats have a Notes field with different contents. For a column, Notes holds gotchas, context or nullability. For a metric, Notes holds caveats.

Entity Clarification is a bulleted list, not a table, and it ends with the instruction "Always clarify which one before querying."

A table entry carries more than its columns. It lists relationships, meaning joins to other tables on a join key and parent-child links through a foreign key, and it lists nested/struct fields if applicable.

Sample Queries offers three slots. The first is a basic SELECT/FROM/WHERE/GROUP BY/ORDER BY query that applies the domain's standard filters, and the second is another common query. The third is a more complex pattern using a common table expression (CTE):

```sql
WITH [cte_name] AS (
    [CTE_LOGIC]
)
SELECT
    [final_columns]
FROM [cte_name]
[joins_and_filters]
```